Turning off web fetch and web search for an agent in Claude Managed Agents takes two per-tool settings, each naming the tool and setting `enabled: false`. They go in a `configs` list, next to a `default_config` that can carry a permission policy of type `auto`. Both fields belong to the `agent_toolset_20260401` entry in the agent's `tools` array, as this TypeScript call to the beta SDK shows:

```ts
const agent = await client.beta.agents.create({
  name: "Coding Assistant",
  model: "claude-opus-5-6",
  system: "You are a helpful coding agent.",
  tools: [
    {
      type: "agent_toolset_20260401",
      default_config: { permission_policy: { type: "auto" } },
      configs: [
        { name: "web_fetch", enabled: false },
        { name: "web_search", enabled: false },
      ],
    },
  ],
});
```